`client.organization.workspaces.service_accounts.add(workspace_id, **params)` adds a service account to a workspace in the Anthropic Python SDK. The call sends POST /v1/organizations/workspaces/{workspace_id}/service_accounts and returns a `ServiceAccountWorkspaceMember`. `client.organization.workspaces.service_accounts.list(workspace_id, **params)` sends GET on the same path and returns `SyncPageCursor[ServiceAccountWorkspaceMember]`. In the example, `client` is the SDK client and `params` holds keyword parameters.

```python
member = client.organization.workspaces.service_accounts.add(workspace_id, **params)
page = client.organization.workspaces.service_accounts.list(workspace_id)
```